**Reproducing a failing check outside the session**

Every time Claude Code is about to run a shell command, Arjun sees `PreToolUse:Bash hook failed` in the transcript. He wrote the command-checking script last week and has been debugging it by asking Claude to run `ls` over and over.

The script is a Claude Code hook, and a command hook receives its event data as JSON on stdin. A transcript message such as `PreToolUse:Bash hook failed` or `PreToolUse:Bash hook error: ...` can mean that the script exited with a non-zero code unexpectedly. Arjun can test it by hand by piping sample JSON into it and then printing the exit code:

```bash
echo '{"tool_name":"Bash","tool_input":{"command":"ls"}}' | ./my-hook.sh
echo $?  # Check the exit code
```

An unexpected non-zero number from `echo $?` confirms this cause, and he can fix the script in his terminal. Other causes include a missing `jq` or a script that isn't executable.